Common licensing terms or common terms of sale are not something the Model Context Protocol project will push companies toward. A proposal that the project standardize how products are licensed or sold would run against a rule that forbids it from promoting standardization of commercial terms. That rule is found in the MCP Antitrust Policy.